**Picking up older MCP authorization topics**

DPoP and Workload Identity Federation for the Model Context Protocol (MCP) are now discussed in threads in `#auth-ig`, replacing the completed `#auth-wg-profiles` channel. Dynamic Client Registration and Client ID Metadata Documents came from the completed `#auth-wg-client-registration`, authorization-server mix-up and token-audience confusion mitigations from the completed `#auth-wg-mixup-protection`, and tutorials beyond the normative spec from the dormant `#auth-wg-improve-devx`; these three get `#auth-ig` threads as needed. All four old Discord channels are read-only archives under the MCP Authorization Interest Group's consolidation.